# Code review: resetting a Slack channel through the Claude Tag API

A teammate wrote a script against the Claude Tag API (beta, Claude Enterprise plan only). It should turn Claude off in a Slack channel and drop that channel's custom model and reply mode. `CHANNEL_ID` holds the channel's `slch_` ID. The submitted body was:

```json
{"settings": {"enabled": false, "model": null, "reply_mode": null}}
```

**What is right.** The script posts to the channel's own path and sends only the settings it means to change, which is how updates work. `"enabled": false` turns Claude off. `"model": null` is correct too, because `null` returns a setting to the value from the workspace or the **Slack** page in Claude Tag settings.

**What must change.** `reply_mode`, the setting for when Claude replies, is the exception to that rule and can't be cleared. Send `{"type": "automatic"}` in place of `null`. The other values it accepts are `{"type": "mention_only"}`, `{"type": "always_awake"}`, and `{"type": "thread"}`.

The corrected request:

```bash
curl -X POST \
  "https://api.anthropic.com/v1/organizations/claude_tag/slack_channels/$CHANNEL_ID" \
  -H "content-type: application/json" \
  -H "x-api-key: $ANTHROPIC_API_KEY" \
  -H "anthropic-version: 2026-10-21" \
  -H "anthropic-beta: experimental-claude-tag-2026-10-21" \
  -d '{"settings": {"enabled": false, "model": null, "reply_mode": {"type": "automatic"}}}'
```

**One assumption to remove.** A comment in the script claims that this call keeps Claude out of any channel. That doesn't hold for a channel shared across Enterprise Grid workspaces, where other controls are needed to keep Claude out. The comment should state this limit.